**How do I make a timed-out non-streaming request fail right away in Claude Code?**

*I'd prefer a quick error over watching it send the same request again.*

Use `CLAUDE_CODE_NONSTREAMING_TIMEOUT_RETRIES`, which requires Claude Code v2.1.285 or later. It limits how many times Claude Code re-sends a non-streaming request that times out. Setting it to `0` makes the request fail on the first timeout, which is the behavior you're describing:

```json
{
  "env": {
    "CLAUDE_CODE_NONSTREAMING_TIMEOUT_RETRIES": "0"
  }
}
```

Placed in `~/.claude/settings.json`, that value applies every time `claude` runs. If you'd accept a few attempts, give it that number instead. The value is a count of re-sends, not the length of the timeout.